Staff at a payments startup have heard that automation is coming and ask their HR lead whether their jobs are going away. He wants concrete examples of what such tools do for designers, operations people and accountants.

Anthropic's October 30, 2025 article "Building AI agents for financial services" says that AI agents, autonomous systems that work with minimal intervention, amplify what a workforce can accomplish rather than replace it when implemented thoughtfully. It named Block and Campfire as organizations doing this and listed three uses. Design teams turn ideas into working prototypes without coding barriers. Operations teams automate case ticket closure. Accounting teams query financial data through natural language, perform flux analyses and access audit support. The article adds that this lets people focus on high-value work that requires their knowledge and expertise.